**Case study: two EBITDA figures in a take-private deal**

M&A due diligence is the worked example in the knowledge-wiki quickstart, part of the anthropics/claude-quickstarts repository. The deal is a real, completed take-private transaction. Its public SEC filings are not stored in the repository but fetched live from EDGAR. Two small files, both marked as synthetic, stand in for internal documents.

One of the synthetic files sets up a deliberate test. It gives an EBITDA estimate on a different basis from the figure the company reported, so a reader can watch the wiki keep the two apart. This reflects how the wiki is designed. Every fact carries its provenance, a conflict between documents remains recorded as a conflict, and a superseded figure remains marked as superseded. The README motivates this by observing that agents searching documents begin each question from scratch, and that the facts between documents aren't in any single passage.

The case can be studied without running code. The notebook, `distill_documents_into_knowledge_wiki.ipynb`, is written to run top to bottom, and each cell ships with the real output of the recorded run. Beyond building and querying the wiki, the notebook checks what ran against the platform's records and measures what a question costs with the wiki and without it. It also points to the dreaming cookbook for keeping the wiki current from agents' transcripts.

Deal work is only one use. According to the README, the same pattern fits any slow-changing corpus that agents query repeatedly, and it lists legal discovery and support over product docs as further cases.